**Q: Surely the default in Anthropic's corporate-legal plugin is to accept whatever Luminance returns and drop it into the findings?**

No. Direct ingestion exists in the plugin's ai-tool-handoff skill, but it is conditional. It happens under the trust level called "use as-is", where the bulk-review tool's output goes straight into diligence findings. That applies only if the practice profile, `~/.claude/plugins/config/claude-for-legal/corporate-legal/CLAUDE.md`, specifies this level, and the skill calls that rare.

A trust level is the setting that decides how much checking the tool's results receive. The other two are "spot-check X%", which samples flagged documents, and "full human review of flagged", where a person reads every flagged document. The skill does not pick the level. It is set at cold-start, based on the team's experience with the tool.